**Q: I always understood that an empty `~/.claude.json` makes Claude Code report the config as corrupted. A teammate saw a different message. Who's right?**

It depends on the version. Before v2.1.318, Claude Code reported a blank configuration file with no backup as corrupted, which matches what you remember. From v2.1.318, that situation has its own startup message:

```text
Claude configuration file at /home/user/.claude.json was empty and no backup holds anything: starting with defaults.
```

Your teammate is seeing the newer behavior. The message means the file was blank, no `.backup` copy holds anything, and Claude Code started with defaults for what the file holds.